**Pulling out one bad patch while the good ones stay**

A team has repaired tool-result trimming, a stripped per-turn reminder and a growing tool list in its Claude API request code, and one repair turns out badly. Removing it is simple only if the three were delivered separately, and separate delivery is also what shows which repair produced an improvement. For models with preserved thinking, including Claude Mythos 5.2 and Opus 5.5+, where rewriting earlier turns invalidates later `thinking` blocks, the working rule is therefore one cause per diff, with each diff measured before the keep-or-revert decision.